**`docker compose run --rm -T setup` and its token variant**

`docker compose run --rm -T setup` reruns the setup component of a Claude Enterprise MCP tunnel on Docker Compose. In a domain or ID correction with a setup-issued server certificate, it is the only command to run, immediately after removing the stored domain on the first host, if you have no setup token for the correct tunnel. With such a token, run this from the deployment directory and paste the token at the prompt:

```bash
(
  printf 'Setup token: '; read -rs API_TOKEN; echo
  export API_TOKEN
  docker compose run --rm -T -e API_TOKEN setup </dev/null
)
```

Research preview tunnels need release 3.0.0 or later.